**`pending` invites and seats in Claude Enterprise**

A `pending` invite is an invitation to a Claude Enterprise organization that has not been accepted yet. On plans with a finite seat pool, such an invite holds a seat. The seat is freed when the invite is withdrawn, which the Admin API can do, or when the invite is left to expire. The rule does not apply to plans without a seat pool, where invites consume nothing.